Which SDK names correspond to the Claude API endpoints `/v1/environments`, `/v1/agents` and `/v1/sessions`? Those paths and their related resources belong to Managed Agents, which Anthropic's SDKs support at the beta stage. A search of an SDK repository for `beta.sessions`, `beta.agents` or `BetaManagedAgents` is the way to locate the bindings. If a language names things differently, look for its equivalent namespace instead.